A logistics team has a deploy script that calls the Claude API and needs a single value from each response. Today the script pipes the output through `jq`, and it broke on a fresh build machine where nobody had installed that tool.

If the calls go through `ant`, the Anthropic command-line tool for the Claude API, the extra dependency is unnecessary. The `--transform` flag extracts fields from a response as part of the same command. Its argument is a GJSON path, an expression that names the part of the JSON to pull out.

The team adds `--transform` and the path to the `ant` command, then deletes the pipe. Their old filters were written for `jq`, so each one has to be expressed as a GJSON path, since that is the syntax `--transform` takes.